Text advice, such as a plan or a course correction, is all that a computer use agent gets back when its executor model consults a stronger model mid-generation through the Claude API. The consulted model has no tools and no context management, so clicking and browsing are beyond its reach, and the executor keeps running the loop. This arrangement is the advisor tool, described as a beta feature in Anthropic's "Best practices for computer and browser use with Claude" (May 13, 2026).